# Worked Example: One Calculus Chapter, Then Homework to Match

A math professor wants to convert handwritten integration notes into course materials using the Claude app. After uploading the notes, the professor asks Claude for a professional-looking LaTeX document that resembles a published textbook page, with colored boxes and precise equations, converted to PDF.

**First result.** In this Claude Academy example, Claude returned a chapter on Integration Techniques as a pair of files. `calculus-integration-chapter.pdf` was the compiled 6-page chapter. `calculus-integration-chapter.tex` was the LaTeX source behind it, suitable for direct editing or as a template for later chapters.

**Follow-up on design.** The professor can stay in the conversation and request richer layout: a visual table of contents at the start of the chapter, margin notes that carry key insights, and "Quick Check" boxes in a different shading, where students test their understanding before moving forward. Call-out boxes and visual hierarchies are also available on request.

**Follow-up on practice.** Claude can write problem sets that complement the chapter, sorted by difficulty and supplied with scaffolding or solution frameworks, meaning partial structure that guides the student's work. The professor writes:

```
Create a separate homework assignment document with 15 integration
by parts problems organized by difficulty. Include worked solution
templates showing the u and dv selection, but leave the actual
integration steps blank for students to complete.
```

This prompt decides how much help students receive. Each template shows the choice of u and dv, and the integration itself remains for the student to do.